To learn whether live transcription is already on, the React `LiveTranscription` component in the Zoom plugin (for the Zoom Video SDK for Web) reads the current status within `useEffect`. Its `isEnabled` state is declared as `false` and is then initialized from the status object's `isLiveTranscriptionEnabled` value. That object is returned by `getLiveTranscriptionStatus()`, a method of the transcription client obtained through `client.getLiveTranscriptionClient()`.

```typescript
const [isEnabled, setIsEnabled] = useState(false);
const transcriptionClient = client.getLiveTranscriptionClient();

// inside useEffect
const status = transcriptionClient.getLiveTranscriptionStatus();
setIsEnabled(status.isLiveTranscriptionEnabled);
```